**Entity ID and SSO URL on the single sign-on card**

The Entity ID and SSO URL are two values that Claude for Government displays on its single sign-on card once SAML is the active protocol. Both are extracted from the identity provider's metadata XML that the tenant administrator pasted into the **IdP metadata XML** field. They are shown so that the administrator can confirm that the connection points where it was meant to.